**Q: Halfway through a TypeScript Agent SDK session I want to change the approval policy on one of my in-process MCP tools. Do I have to restart the session?**

A restart isn't needed. Pass that server's config to `setMcpServers()` with a new `tools` value, meaning the list of policy entries such as `{ name: "delete_record", permission_policy: "always_deny" }`. The new value takes effect from Claude's next call to that server's tools, and the same route lets you lift a policy.

Be careful about what else goes in the call. It must also include your other in-process servers and any server that an earlier `setMcpServers()` call added, or it disconnects them. Policy lists require Agent SDK v0.3.301 or later and Claude Code v2.1.301 or later.